Someone building a Zoom integration has to pick the right Zoom surface, shape the implementation, track down failures and find the relevant Zoom references. A Claude plugin that helps with each of these steps, without requiring the whole doc tree to be read first, sits in the `partner-built` folder of the GitHub repository `anthropics/knowledge-work-plugins`. It is called the Zoom plugin, its path is `partner-built/zoom-plugin`, and its scope is planning, building and debugging Zoom integrations.